**Compress Pictures and Compress Media in PowerPoint**

Compress Pictures and Compress Media lighten a presentation before you ask Claude for M365 for large PowerPoint changes. Compress Pictures is under Picture Format; run it with "Apply only to this picture" cleared. Compress Media handles audio and video and is under File, Info, in PowerPoint on Windows. Save a copy of the presentation before compressing, because deleting cropped picture areas and discarding editing data cannot be undone.